**`end_running_calls` and the last results message**

`end_running_calls` is the cleanup function of Anthropic's Python async tool loop for the Claude Messages API. It gathers unsent final results, gives each call that is still running a `failed` result, and passes them all to the results helper `add_results`:

```python
try:
    run_loop()
finally:
    end_running_calls()
```

If the loop stopped before storing a response, either after an error or after a response that stopped early (such as `max_tokens`), then no response follows the last tool results. The closing results are merged into that last results message, each replacing the older result of its call. Cleanup sends no request.